**Troubleshooting: Claude Code can't verify the Remote Control policy**

*Feature:* Remote Control, which connects claude.ai/code or the Claude app for iOS and Android to a Claude Code session running locally.

*Symptom.* The wording depends on what tried to connect.

- Running `/remote-control` or `claude remote-control` prints `Couldn't verify your organization's policy for remote control.` and then says what to do next.
- Auto-connect, which connects when a session starts, reports `couldn't verify your organization's policy — check your network connection and try again`. The notification prefixes this with `Remote Control failed`, and the conversation prefixes it with `Remote Control disconnected`. The session leaves Remote Control off afterward.

*Cause.* Claude Code tried to fetch your organization's policy, failed, and found no saved copy on this machine to fall back on. Without confirmation that the organization permits Remote Control, it keeps the feature off. Expect this after launching offline, launching before the VPN is up, or working behind a proxy that interferes with the request. A slow link can trigger it too, because the first request may not have finished yet.

*Fix.*

1. Get the network connection working before anything else.
2. Restart Claude Code if the message tells you to.
3. Run `/remote-control`, or repeat the command that failed.
4. If the message returns, run `claude doctor` and read the `Organization policy` line, which gives the reason the policy didn't load.

*Version note.* Before v2.1.281, Claude Code reported this same state as `Remote Control is disabled by your organization's policy`. On those versions, that text can therefore mean the policy was never loaded on the machine.